An intern at a regional bus company has been asked to add plain-language delay notices to the rider app. The company's services call models with Amazon Bedrock's InvokeModel API, and she has been piecing together instructions from forum posts of uncertain age.

Anthropic has a page for this route. Calling Claude through Amazon Bedrock's `bedrock-runtime` endpoint, meaning the InvokeModel and Converse APIs, is covered in the Claude Platform documentation at https://platform.claude.com/docs/en/build-with-claude/claude-on-amazon-bedrock-legacy. That page should replace her forum notes.

If she picks Claude Haiku 4.5, the model is available on that endpoint, and it must be named with its Bedrock-style ID, `global.anthropic.claude-haiku-4-5-20251001-v1:0`. Claude Haiku 4.5 has legacy status: it remains active, and Claude Haiku 5.5 is the current Haiku model that developers should consider moving to.